The owner of a small online furniture shop pays for ads on several platforms and already uses Claude for other parts of the business. She wonders whether something exists that would let Claude work on her paid advertising too, so that she would not have to open a separate tool for it.

The Claude marketplace lists a plugin named GoMarble, at claude.com/marketplace/plugins/gomarble. Its listing describes it as "GoMarble's paid media agent inside Claude." Paid media here means advertising bought on platforms such as Meta, Google, TikTok, LinkedIn and Microsoft Ads, which the listing names as ones the plugin connects. The description is GoMarble's own account of the product: an agent from GoMarble that is used from within Claude. For the shop owner, the listing answers her question directly, since the plugin is presented as a way to handle paid media work inside Claude.